"Why This Study Now" is the third paragraph of the Study Rationale in Anthropic's clinical-trial-protocol skill (healthcare plugin, repository anthropics/healthcare). It cites recent developments such as a newly available intervention, new understanding of the disease or recent FDA guidance, along with preliminary evidence from preclinical data, pilot studies and similar trials. The "Study Impact" paragraph that follows explains what the study contributes to the field, how results will inform clinical practice or regulatory decisions, and what future research they enable.